**Admin controls in Claude for Government Desktop: is it just one spending total for the whole agency?**

No, the controls are finer than that. Administrators of Claude for Government Desktop can allocate spending across departments and control it. They can also track usage at two levels of detail, per user and per model. Setting defaults is a further ability that administrators have. Anthropic listed these capabilities in its July 7, 2026 changelog entry, which announced that Claude Code and Claude Cowork were available to public sector teams in public beta in Claude for Government Desktop.